Karim manages tooling for a customer support department whose company uses Claude Enterprise. He is designing a small form where team leads pick how a company-owned Plugin is offered to their group, and he needs the exact list of choices for the dropdown.

The form can call Set Plugin Installation Setting in the Plugins API, `POST /v1/organizations/plugins/{plugin_id}/installation_settings/{target}`. The chosen value travels in the body parameter `installation_preference`, which is the installation setting that the target will hold for the Plugin. It takes one of four strings: `required`, `auto_install`, `available` or `not_available`.

A request body for one choice looks like this:

```json
{"installation_preference": "available"}
```

Karim's dropdown therefore has four entries mapped to those strings, and `target` is the lead's RBAC Group ID, prefixed `rbac_group_`. The backend authenticates with an Admin API key that has the `write:plugins` scope.